**Q: How many tools does the Tomba plugin for Claude have, and what are they called?**

Eleven. The Tomba MCP Server, a Claude marketplace plugin that integrates with the Tomba.io API, lists these tools:

- `domain_search`
- `email_finder`
- `email_verifier`
- `email_enrichment`
- `author_finder`
- `linkedin_finder`
- `phone_finder`
- `phone_validator`
- `email_count`
- `similar_finder`
- `technology_finder`

Four of the names begin with `email_` and two begin with `phone_`. Six end in `_finder`. The marketplace listing describes the server's tools as being for finding and verifying email addresses, enriching contact information, and discovering phone numbers, and it says the server also offers resources and prompts in addition to the tools.